**A bouncing Dock icon and no sound**

Tomás, a graduate student cleaning survey data on a Mac, runs Claude Code in Apple Terminal. When Claude finishes while he is reading a paper, the Terminal icon bounces in the Dock without a sound. His labmate uses the same app and gets no signal at all.

Both results match Claude Code's default notification in Apple Terminal, which makes no sound. Claude Code looks at the "Audible bell" option in the Terminal profile. If that option is off, it sends a bell character. Otherwise it sends nothing.

The bell character becomes visible only through the profile's other options. It shows as a window flash, or as a Dock bounce while Terminal is in the background, if "Visual bell" or the Dock bounce option is on. To actually hear it, Tomás sets `preferredNotifChannel` to `"terminal_bell"` and turns on **Audible bell** under **Settings > Profiles > Advanced**.